**Q: I'm new to sales and I have one GoHighLevel deal that I don't know what to do with. Can the Sales Pipeline for GoHighLevel plugin in Claude tell me how to move it along?**

The plugin has a skill for that situation, named `plan-next-step`. Its description says that it reads everything about one GoHighLevel deal and states the next step to take, with a message or task ready. The skill works on a single deal rather than the whole pipeline. It is used when someone asks what to do with a deal, how to move it forward, or for a deal summary. Sales Pipeline for GoHighLevel is a MakeBox plugin in the Claude plugin marketplace.